After wiring up his chat client, Kwame, a support operations analyst, asks for a list of his agents and gets nothing back. He had assumed the setup would make one for him.

The MCP server quickstart for Claude Managed Agents (`managed-agents/mcp-server-typescript` in Anthropic's claude-quickstarts) creates no agents. It drives the agents already in the workspace. Those are created and updated elsewhere: with the `ant` CLI, in the Console, or with another quickstart's setup script. With an empty workspace, Kwame can run this in `../slack` or `../chat-sdk`:

```bash
./agents/setup.sh
```

The one resource the server does need is an environment, which `environment.yaml` defines. It is required because `sessions.create`, the call that starts a session, takes an `environment_id`. Once he has agents and that environment, `list_agents` and `create_session` have something to work with.